AppFollow AI Toolkit is a plugin listed in the Claude marketplace. It supplies analyst workflows that run over the AppFollow MCP (Model Context Protocol) connection, and its listing names three jobs: finding and tracking apps, understanding what users complain about, and finding keyword opportunities. The workflows use the user's own OAuth-authenticated session with AppFollow.